**Creating a non-human account for a deploy pipeline**

*I have an Admin API key for our Claude Console organization. Can I use it to create a bot identity for CI from Python?*

The identity you want is a service account, a non-human member of the organization, but an Admin API key (`sk-ant-admin01-...`) is rejected by those endpoints. They accept only an OAuth token with the `org:admin` scope, which you get with `ant auth login --profile admin --scope org:admin` and load by constructing the client with `profile="admin"`. With `anthropic>=1.1.0`:

```python
service_account = client.beta.organization.service_accounts.create(
    name="ci-research",
    description="Deploy pipeline for the research team",
)
```

The `name` is a slug of lowercase letters, digits and hyphens, unique in the organization. In the Claude Cookbook's run, which passed only a name and description, the account came back with an ID starting with `svac_` and an `organization_role` of `developer`.